**Q: I want our finance groups visible only to the finance organization in Claude. I thought centralized management let you scope groups per org?**

Not yet. In Claude's centralized management, in beta on Enterprise plans, the Groups page of the parent console at admin.claude.com holds two kinds of group: directory groups synced from your identity provider, and groups created by hand.

The feature you're describing is group availability, which will let you choose which child organizations (the individual Claude organizations under your company's parent) can see and use each group. It isn't available yet. Until it is, every Enterprise child organization admin can see every group under the parent, so your finance groups are visible to the admins of your other Enterprise organizations too.